**Worked example: classifying an online store's Claude features one by one**

An online retailer uses Claude in several customer-facing features. Claude Platform distinguishes promptable offerings from non-promptable ones, where output or instructions are constrained. The retailer's developer compares each feature with its typical classification by noting what the shopper does and what the shopper receives.

**Catalog text.** Shoppers browse, and they read descriptions written from the store's product data. The output is fixed, so this matches a non-promptable offering. Expense categorization is non-promptable for the same reason: a submitted transaction gets a category from the developer's list.

**Product finder.** A shopper types "a warm jacket for rainy hikes" and sees matching listings from the store's catalog. The request is in the shopper's own words, but the output is limited to listings, which makes it non-promptable. Travel search works on the same principle: a freely described trip returns only hotels or flights from the developer's inventory. A designer then suggests showing Claude's unrestricted replies next to the jackets. With that change the shopping assistant would be promptable.

**Checkout.** When the shopper makes a purchase, a fraud check returns "Approved" or "declined". Instructions and output are both limited, so it is non-promptable.

**Help chat.** Here the developer runs a test. A question about returns gets an answer from the store's help content. A request for an essay is the revealing case. A support assistant that draws only on help content and declines everything else is non-promptable. One that end customers can also have write code or an essay is promptable.